**The exact constraint `=2.1.0` on a Claude Code plugin dependency**

`=2.1.0` is an exact version constraint that pins a Claude Code plugin dependency to a single release. It goes in the `version` field of an entry in the plugin's `dependencies` array:

```json
{ "name": "secrets-vault", "version": "=2.1.0" }
```

When no other installed plugin constrains that dependency, it stays at `2.1.0`. Auto-update skips newer versions for as long as the plugin that declares the pin is installed.